Finance has asked why a board-game rules referee costs so much per question, and the developer is hunting for an off switch for the model's reasoning. The app uses Claude Opus 5.5 for disputes and Claude Sonnet 5.6 for simple lookups.

Neither model has that switch. Adaptive thinking is always on for both, and `thinking: {"type": "disabled"}` returns a 400 error at any level. The main control over how much they reason and what a request costs is the effort parameter, which both models accept at `low`, `medium` (their default), `high`, `xhigh` and `max`. In Python:

```python
response = client.messages.create(
    model="claude-opus-5-5",
    max_tokens=4096,
    messages=[{"role": "user", "content": "Can a player trade before rolling?"}],
    output_config={"effort": "low"},
)
```

Lower levels give up some capability, so the developer should test several on real questions.